Performance timing from Claude Desktop on third-party (3P) uses `claude.ai` and a group of `browser-intake` hosts: `browser-intake-datadoghq.com`, `browser-intake-datadoghq.eu`, `browser-intake-ddog-gov.com`, `browser-intake-us3-datadoghq.com`, `browser-intake-us5-datadoghq.com`, `browser-intake-ap1-datadoghq.com`, and `browser-intake-ap2-datadoghq.com`. Crash and error reporting goes to `claude.ai` in version 18.19841.0 and later. Together these make up the essential telemetry hosts, and a corporate perimeter firewall should allow them whenever `disableEssentialTelemetry` is `false`.